**Q: I'd like my app to add pods by itself when it gets busy. Does the example Kubernetes skill in Anthropic's plugin-dev plugin show how?**

Yes. The Kubernetes Operations skill in plugin-dev's advanced plugin example (`anthropics/claude-plugins-official`) uses a HorizontalPodAutoscaler, which scales automatically based on metrics:

```yaml
apiVersion: autoscaling/v2
kind: HorizontalPodAutoscaler
metadata:
  name: api-hpa
spec:
  scaleTargetRef:
    apiVersion: apps/v1
    kind: Deployment
    name: api
  minReplicas: 2
  maxReplicas: 10
  metrics:
    - type: Resource
      resource:
        name: cpu
        target:
          type: Utilization
          averageUtilization: 70
```

The resource uses the `autoscaling/v2` API version, and `scaleTargetRef` points to the Deployment named `api`. The sample sets a minimum of 2 replicas, a maximum of 10 and a CPU `averageUtilization` target of 70.